**Restricting Claude to a fixed set of labels**

Positive, negative, neutral: a sentiment classifier needs Claude to pick from a closed list like this one. Beginning the assistant's final turn on Claude's behalf, known as prefill, used to be a way to force the pattern, but Claude 4.6 and later models and Claude Mythos Preview reject it with a 400 error. For these models, put the three valid labels into an enum field of a tool that Claude can call. Alternatively, describe the answer with a schema and use the structured outputs feature.